**Freezing a Padlet board at a deadline: possible via Claude?**

Yes, in two ways. The Padlet connector for Claude can schedule automations, and a timed freeze is one example of such an automation, so a padlet (a Padlet collaborative board) can be set to freeze at a chosen moment. The connector can also freeze or unfreeze a board on demand when you ask. Its tool list includes `create_automation` and `freeze_padlet`. Scheduling suits a deadline you know in advance, and the on-demand option covers a freeze or unfreeze you want right away.